**Q: We track all security work in our own systems. How do we get findings out of Claude Security?**

There are three routes for exporting findings into your own tracking and notification systems:

- **The Claude Security API**, which lists and reads projects and findings using a personal access token created under Claude Security settings.
- **The Claude Security connector (MCP)**, which lets Claude and Claude Code list and read your projects and findings.
- **Webhooks**, also created under Claude Security settings, which push new-finding events into systems such as Slack or Jira.

A webhook suits alerts about new findings, while the API suits a tool that reads findings programmatically. Claude Security is in beta for Enterprise plans.